The HIPAA configuration, unified or earlier, takes effect in a Claude Code session only when two things are true: the developer is signed in with a Claude Enterprise account, and Claude Code connects directly to the Claude API. Other connections are not shut off. Developers using them can go on working in Claude Code, but those sessions don't apply the HIPAA configuration.